`allowManagedHooksOnly` is a setting that administrators turn on in Claude Code managed settings to block hooks defined in user, project, and local settings. Hooks are handlers that Claude Code runs automatically at lifecycle events. Without that restriction, hook entries merge across settings levels: each of the user, project, and local files contributes its own hooks, and none of them removes a hook that comes from managed settings.